Support for the `output-300k-2026-03-24` beta header extends beyond Claude Sonnet 5. On the Message Batches API, it allows up to 300k output tokens on these other listed models:

- **Opus:** Claude Opus 5.5, Claude Opus 5, Claude Opus 4.8, Claude Opus 4.7, Claude Opus 4.6
- **Sonnet:** Claude Sonnet 5.5, Claude Sonnet 4.6
- **Haiku:** Claude Haiku 5.5

The 300k limit is in beta and applies to batch requests.